**I asked for Friday 8 PM in New York, but the Claude API came back with May 9, 2026, which is a Saturday. Did I break the cron expression?**

The expression is fine, and you are reading a UTC timestamp. When you create a Claude Managed Agents scheduled deployment (beta), the response fills `schedule.upcoming_runs_at` with the next fire times so that you can confirm the schedule. For `"0 20 * * 5"` in `America/New_York` it looks like this:

```json
"upcoming_runs_at": [
  "2026-05-09T00:00:00Z",
  "2026-05-16T00:00:00Z",
  "2026-05-23T00:00:00Z"
]
```

Midnight UTC on May 9 is 8:00 PM on Friday, May 8 in New York. These values show the exact schedule that you configured, while actual execution has jitter applied to distribute load, so real start times differ slightly.